**Multi-document agents: retrieval in two stages**

Retrieval-augmented generation (RAG) answers a question by fetching relevant text and giving it to a language model. The Claude Cookbook recipe "Multi-document agents", written by Ravi Theja and published on March 2, 2024, applies RAG to a large number of documents using Python, LlamaIndex and Claude. Its organizing idea is the DocumentAgents concept: every document has a ReAct agent of its own, and a top-level retriever decides which of those agents receives a query. A ReAct agent works in a loop of thought, action (a tool call) and observation until it can give an answer.

At the lower stage, each document is indexed twice. `VectorStoreIndex.from_documents(...)` produces a vector index and `SummaryIndex.from_documents(...)` produces a summary index. Calling `.as_query_engine()` on each one yields two query engines, which become the agent's tools.

The upper stage is another vector index, built over `IndexNode` objects that each point to one agent. With those nodes collected in a list called `objects`, the router is:

```python
vector_index = VectorStoreIndex(
    objects=objects,
)
query_engine = vector_index.as_query_engine(similarity_top_k=1, verbose=True)
```

A query therefore passes through two choices. The top-level engine first selects a document agent, and that agent then picks its vector tool or its summary tool according to the question. The recipe's documents are Wikipedia pages about five cities, and its first test is:

```python
response = query_engine.query("What is the population of Toronto?")
```

That question is routed to the Toronto `ReActAgent`, which calls `vector_tool`. The text of the answer is available as `response.response`.